When is it time to list MCP and authorization server hosts again after a rollback? For self-hosted Claude Managed Agents landing on a release with workload authorization grants (beta), wait until `agent_identity.wag` has been set and every missing or altered `wag` credential has a replacement. A restore adds two conditions: post-backup deletions are redone, and previously stopped agent access is stopped again. Once those are complete, return what you removed to the `mcp` lists, `CMA_MCP__ALLOWED_HOSTNAMES` and any other setting that was cleared.